Execute only on stop reason `tool_use`, and keep any still-open block out of the following request. These precautions on the Claude API guard against a tool call whose block never closes and whose input is truncated, which can happen with a strict tool. The same kind of tool can also send its input in bigger pieces or entirely at the end of the call, even when fine-grained tool streaming, the unbuffered delivery mode, is switched on.